`mcp_oauth` vault credentials cannot be validated from code running in a `limited` Claude Managed Agents sandbox (beta, header `managed-agents-2026-04-01`). The Claude API answers such a validation request with status 400 and a message that begins:

```text
Requests sent from a sandbox with restricted network access are not allowed to validate a credential.
```

The validation call needs to be moved out of the sandbox.